**Claude Code v2.1.267 and artifact encoding checks**

Version v2.1.267 is the dividing line for where a badly encoded artifact file gets refused. Before it, Claude Code uploaded a file that wasn't valid UTF-8 text, or that contained the replacement character `U+FFFD`, without checking it, and the server refused the publish. From v2.1.267, Claude Code refuses such a file itself before uploading anything.